**Finding which Entra attribute holds which address**

When tracing why SCIM and SSO give Claude different emails, it helps to work back from the value to the Microsoft Entra ID attribute. An employee-ID-style value may come from `userPrincipalName`, which SCIM maps to `userName` by default. The standard address that an OIDC or SAML email claim commonly carries is in `mail`. The Exchange or M365 primary address is associated with `proxyAddresses`, and alternative contact addresses such as aliases or secondary emails sit in `otherMails`. The mismatch concerns Enterprise plans and Console organizations that use SCIM provisioning.